**Our Claude apps gateway is deployed and running. How do I get the developers' copies of Claude Code to start using it?**

Rollout happens on the client machines, in the file `managed-settings.json`. Anthropic's instructions are to configure two parameters there: `forceLoginMethod` and `forceLoginGatewayUrl`. With those in place, Claude Code clients connect to your Claude apps gateway on first boot. From then on the gateway handles the rest of the policy: developers authenticate through your identity provider, the client applies the managed settings defined on the server automatically at sign-in, and the gateway enforces them on every request.